`client_request_id` is an attribute of `claude_code.api_error`, the OpenTelemetry event that Claude Code logs when an API request to Claude fails. Its value is a UUID generated on the client and sent as the `x-client-request-id` request header. It differs from `request_id`, the server's API request ID, which looks like `"req_011..."`. A timeout or connection error may never produce a server `request_id`, and `client_request_id` is available even in those cases.